A managing director at a boutique firm tries the agents from Claude for Financial Services and finds that the output doesn't use house terminology, the slides ignore the firm's branding, and one workflow is missing. He asks his analyst, Yuki, what can be changed.

The agents and plugins in anthropics/financial-services are reference templates, meant to be tuned to how a firm works. Yuki has five options:

- Point `.mcp.json`, the connector file, at the firm's data providers and internal systems.
- Add the firm's terminology, processes and formatting standards to skill files, which hold the methods Claude draws on.
- Run `/ppt-template` to teach Claude the branded PowerPoint layouts.
- Edit `agents/<slug>.md` so an agent's scope matches how the team runs the workflow.
- Copy the structure to cover a workflow the repository lacks.